READY TO SIGN, NEEDS CHANGES and BLOCKED are the three verdicts a business owner can see beside the counterparty and agreement type in the title line of a contract summary. Below it, the first paragraph describes the deal in business terms, for example "this is the contract for the dashboard tool the marketing team wants." The next paragraph states the catch, if there is one. A "What you need to do" checklist and an "Approval" line with approver and timing finish the page. This layout belongs to `stakeholder-summary`, a skill in the commercial-legal plugin of Anthropic's claude-for-legal repository.